Before adding a music integration to his assistant, a taxi driver asks his daughter to check whether it has anything for charts, new music, suggestions and playback, since those are the things he cares about between fares. She looks at the Melon plugin in the Claude marketplace and reads its list of tools, the named functions the plugin provides. Among its 24 tools are `chart_get`, `newest_get_content`, `player_play_content` and `playlist_get_recommended`. Two more share the `recomm_` prefix: `recomm_dj_mallang_songs` and `recomm_similar_songs`. These sit alongside the plugin's stated features, which include exploring a variety of Melon charts, personalized music recommendations, and playing songs directly in the Melon app. The listing notes that the service is currently available in Korean only.